Imagine a chat application that keeps only the last ten messages and drops the oldest one before each Claude API call. The history stays small, but content already sent changes with every request, so the prompt cache starts over each time and the faster first token that cache reads bring is given up. This sliding-window pattern is per-turn client-side trimming, and it is an expensive choice for an application trying to respond quickly.